Writing a protocol for a clinical trial of a drug or a medical device is one task covered by the anthropics/life-sciences marketplace for Claude Code. According to the repository's README, one of its skills generates such protocols in FDA/NIH-compliant form. That skill is named Clinical Trial Protocol, and it is identified by the plugin ID `clinical-trial-protocol@life-sciences`.